# Comparison: API keys or AWS signatures for reading `anthropic_access` events

Anthropic's Compliance API exposes an Activity Feed, and Access Transparency places an `anthropic_access` event there when Anthropic staff view covered data. How you authenticate to that feed turns on one question: is the organization on Claude Platform on AWS?

| | Not on Claude Platform on AWS | Claude Platform on AWS |
| --- | --- | --- |
| Credential | A Compliance Access Key or an Admin API key | AWS credentials that sign every request |
| Required permission | The key must be able to read the Activity Feed | The IAM principal needs `aws-external-anthropic:ListComplianceActivities` |
| Prerequisite | The Compliance API is set up and on | The Compliance API is on |

**With a key**, the sequence is short. Set up the Compliance API, create one of the two key types, and read the `anthropic_access` events from the feed.

**With AWS credentials**, build an HTTPS `GET` from these parts and sign it:

```text
Host:    aws-external-anthropic.{region}.api.aws
Path:    /v1/compliance/activities
Header:  anthropic-version: 2023-06-01
Query:   activity_types%5B%5D=anthropic_access   (optional)
```

Fill in `{region}` with a region where one of your workspaces is located. The query string is a filter that limits the response to Access Transparency events, and you can omit it. If you include it, send `%5B%5D` exactly as written. Decoding it to literal brackets causes a signature mismatch.